**What kinds of projects actually call for MCP Events?**

Three patterns suit the Events extension of the Model Context Protocol (`io.modelcontextprotocol/events`, in Beta). The first is reacting to upstream activity that an agent should act on: new messages, repository pushes, payments, incidents or calendar changes. The second is unattended agents, which run in the background with no user present and need to be woken when something happens. The third is filtered streams, where subscription arguments cut a large stream down to what matters, as in "P1 incidents for service X" or "email from this sender". Waiting on a long-running operation that the client started itself is a different case, and MCP Tasks handles it.